# Worked example: three attempts at an ultrareview with a note

Priya has been changing login code and wants ultrareview, the research preview cloud review in Claude Code, to look for bugs. She is signed in with her claude.ai account.

**Attempt 1**

```text
/code-review ultra auth
```

She means "auth" as a topic, but Claude Code interprets a lone word as a branch name or PR reference. Since `auth` is not a branch in her repository, she gets the closest-branch error that a mistyped branch name would trigger. To be kept as a note, her text needs more than one word and must not be a branch name or PR reference.

**Attempt 2**

```text
/code-review ultra check my auth changes
```

The text now qualifies as a note, yet ultrareview refuses. Priya is on the base branch with nothing uncommitted, so the diff against the base is empty. The refusal names the branch it compared against, identifies her case, and suggests a way out. Another empty-diff case is a branch whose commits already belong to the base. The suggestions depend on the case and include switching to the branch that holds the work, staging or committing local edits, and passing a different base.

**Attempt 3**

She checks out her feature branch and repeats the same command. The launch dialog displays her note, and she confirms. The note does not narrow the review to authentication files: ultrareview covers her current branch exactly as `/code-review ultra` with no argument would. When the findings come back, Claude relates them to the note she wrote about her auth changes.